**Q: Could someone show me a working command line for taking a person out of our Anthropic organization? I just want something I can paste into a terminal.**

This curl command calls the Claude API's Remove User endpoint, which removes a member from the organization:

```bash
curl https://api.anthropic.com/v1/organizations/users/$USER_ID \
    -X DELETE \
    -H 'anthropic-version: 2026-10-21' \
    -H "Authorization: Bearer $ANTHROPIC_API_KEY"
```

Set `USER_ID` to the ID of the User you're removing, and set `ANTHROPIC_API_KEY` to your API key, which is sent as a bearer token in the `Authorization` header. The `-X DELETE` flag selects the HTTP method. The `anthropic-version` header is optional for this endpoint, and the command above sets it to `2026-10-21`.